Eligibility to submit an MCP server to the Claude Connectors Directory depends on the Claude plan. Anyone on a paid plan can submit. Team and Enterprise plans are the exception in who does it: on those plans, an Owner makes the submission. Role and organization requirements also apply. Submissions go through the developer portal at claude.ai/directory/manage.